Cache invalidation in Claude prompt caching turns reads into writes: the part of the request prefix affected by a change is written to the cache again. A write to the 5-minute cache is billed at 1.25x the input price. A cache read is billed at a small fraction of the input price, and that fraction differs by model, for example 0.05x on Claude Opus 5.5 and 0.1x on Claude Haiku 5.5.